**When a large build gets stopped in a Claude Code cloud session**

A memory-intensive test run or a large build job can be stopped by the VM if it needs far more memory than the session has. In an Anthropic-hosted environment, a Claude Code cloud session gets roughly 16 GB of RAM, alongside about 4 vCPUs and 30 GB of disk. These figures are the environment's resource limits. Treat them as approximate, since they may change over time.